**Stop Work with curl on the Claude API**

The beta Stop Work endpoint is called on the Claude API at `api.anthropic.com`, with the environment ID and work item ID placed in the URL. The command below sends the JSON content type, the `anthropic-version` and `anthropic-beta` headers, the API key as a bearer token, and an empty body. It stops one work item in a self-hosted environment.

```bash
curl https://api.anthropic.com/v1/environments/$ENVIRONMENT_ID/work/$WORK_ID/stop \
    -H 'Content-Type: application/json' \
    -H 'anthropic-version: 2026-10-21' \
    -H 'anthropic-beta: managed-agents-2026-04-01' \
    -H "Authorization: Bearer $ANTHROPIC_API_KEY" \
    -d '{}'
```